Consent form changes are handled the same way in both example compliance statements of the NIH/FDA clinical trial protocol template used by Anthropic's clinical-trial-protocol skill. All such changes will be approved by the Institutional Review Board (IRB). A determination will also be made on whether new consent needs to be obtained from participants who gave consent using a previously approved consent form.